Maintaining one implementation or adapter for MCP-UI and another for OpenAI's Apps SDK was among the costs developers faced while the Model Context Protocol had no formal UI standard. Hosts could also differ slightly in behavior, patterns for security and auditability varied, and a server had no dependable expectation of UI support. SEP-1865, dated 2025-11-21, cited these limitations in proposing the MCP Apps extension.